Two colleagues installed the same Claude Code plugin in different ways, and its skill answered to a different name on each machine. Chidi, the plugin's author, could not write one set of instructions that worked for both.

His plugin declares its skill like this:

```json
"skills": ["./"]
```

Before Claude Code 2.1.94, a skill declared that way took its invocation name, the name used to call it, from the directory basename, meaning the final folder name in the path. Since 2.1.94, such skills use the `name` field in the skill's frontmatter, the block of fields at the top of the skill file. This gives a stable name across install methods. Chidi puts the name he wants in the frontmatter `name` field and asks his colleagues to run 2.1.94 or later.